# Questions and Answers on TopCounsel by The L Suite

**What is TopCounsel?**
TopCounsel by The L Suite is a Claude marketplace plugin that recommends outside counsel, the external lawyers an organization brings in for legal work. The recommendations come from in-house counsel, the lawyers on an organization's own staff, through insights and rankings from The L Suite. The aim is to match a user's specific matter with the right outside counsel.

**Which tools does the plugin list?**
Its marketplace listing names only one, `find_outside_counsel`.

**What decides how outside counsel are ranked?**
According to The L Suite, a proprietary ranking algorithm does. The L Suite says the algorithm draws on interviews with outside counsel, on evidence of expertise that outside counsel provide, and on each outside counsel's speaking engagements and content. It also names overall aggregated member sentiment and other internal datasets as drivers.

**Does outside counsel contribute to the ranking inputs?**
By The L Suite's description, yes. Evidence of expertise is provided by outside counsel, and outside counsel interviews are a named input, alongside the aggregated sentiment of members.

**Where can a reader learn more?**
Two addresses appear in the listing for further information: topcounsel.ai and lsuite.co.